# Incident review: three services failed after one Console toggle

**Summary.** Three workloads on the Claude API lost their Model Context Protocol (MCP) tools on the same afternoon, while a fourth kept running. No code had been deployed.

**Background.** The MCP connector is a beta feature that lets a request reach remote MCP servers through the `mcp_servers` parameter, with no MCP client in the application.

**What each team saw**

- The support chatbot calls the Messages API with `mcp_servers`. Its requests failed with the error code `organization_mcp_servers_disabled`.
- The reporting job submits message batches. Each request in the batch that carried `mcp_servers` came back with an `errored` result.
- The research agent runs on Claude Managed Agents. Its sessions could no longer use MCP servers.
- The internal Python tool runs its own MCP client and converts tools with the Anthropic SDK's client-side MCP helpers. It was unaffected.

**Cause.** An organization admin had switched off **Allow access to the MCP connector** on the Capabilities page of the Claude Console (platform.claude.com/settings/capabilities). That error code has exactly this meaning: the request included `mcp_servers` while the setting was off.

**Why it was missed at first.** The setting is on by default, so no team had thought about it. A change can take up to an hour to apply, which separated the toggle from the first failures. The Python tool's health also misled responders, because the setting has no effect on MCP clients that you run yourself.

**Follow-up**

1. Alert on `organization_mcp_servers_disabled` and route it to the organization admin.
2. After re-enabling the setting, allow up to an hour before judging the result.
3. Record that the setting exists only on the Claude API, Claude Platform on AWS, and Claude Models on Google Cloud (Anthropic managed).
4. For workloads that must keep MCP tools while the connector is off, plan a self-run client with the client-side helpers.